Two screens in a museum's audio-guide tool need the same data in different shapes. An export button must dump every Claude message batch (a group of requests submitted for batch processing) that the museum has sent, while a browse view loads one chunk at a time when a curator clicks "More".

The Anthropic Java SDK covers both with its two pagination styles. For the export, `autoPager()` yields items one by one across all pages and requests further pages by itself. For the browse view, the page object's `items()`, `hasNextPage()` and `nextPage()` leave each fetch to the application.

```java
BatchListPage page = client.messages().batches().list();

// Export: every item on every page
for (MessageBatch batch : page.autoPager()) {
    System.out.println(batch);
}

// Browse view: the current page, then the next on demand
for (MessageBatch batch : page.items()) {
    System.out.println(batch);
}
if (page.hasNextPage()) {
    page = page.nextPage();
}
```